**Q: I manage our integrations and a colleague told me the DataGrail plugin for Claude has a tool for integration errors. Is she right?**

She is right: `fetch_integration_errors` is among the tools on DataGrail's Claude marketplace listing. It is one of six tools with integrations in the name:

- `fetch_configured_integration_catalog`
- `fetch_integration_catalog`
- `fetch_integration_errors`
- `fetch_available_integrations`
- `fetch_my_integrations`
- `fetch_privacy_request_integration_stats`

All six start with `fetch_`. The two catalog tools are separate entries that differ by the word "configured", and available integrations and "my" integrations likewise have separate tools. The listing gives the tool names only, without parameters or descriptions.